**Q: MailerLite plugin for Claude: how many tools, and covering what?**

The MailerLite listing in the Claude marketplace names 24 tools, the named operations the plugin provides to Claude. They cover three areas: subscribers (including imports), campaigns and groups. Nine relate to subscribers, counting the import tool `get_single_import` alongside eight others such as `add_subscriber` and `list_subscribers`. Eight deal with campaigns, for example `create_campaign` and `schedule_campaign`. The remaining seven are for groups, among them `list_groups` and `assign_subscriber_to_group`. Nine, eight and seven add up to the 24 on the listing.